Before rolling Claude Desktop out to a university department, an IT technician named Grace was typing setting names one by one into her device management tools. She wanted ready-made definitions that she could load instead.

Claude Desktop can produce them. Version v5.11492.0 (2026-11-12) added the menu command Developer > Export Configuration Template, which exports policy templates in two formats, ADMX and Profile Manifest. The export can cover the settings of standard Claude Desktop, the settings of third-party inference, or both.

Grace opens Claude Desktop on v5.11492.0 or later, chooses Developer > Export Configuration Template, and exports the set that fits her rollout. A department using only standard Claude Desktop needs that set alone, while one that also runs third-party inference can export templates for both.